**Private GitHub marketplace, auto-update enabled in Claude Code, plugins never refresh. Fix?**

If your git credential helper has no stored credential for the host, that would explain it. Claude Code's background auto-update checks for new commits without ever prompting, so on an HTTPS remote a helper that needs to ask for a login can't answer, and the update fails quietly. Sign in to the helper first so it holds a credential. For GitHub, run these in order:

```bash
gh auth login
gh auth setup-git
```

After that, the background check can authenticate and keep the marketplace current. A plugin's new copy still arrives only when its computed version changes.